Before any bulk account change, Ingrid, a university department's systems administrator, counts on paper how many people should be affected. Four staff members left this term, and she wants the same reassurance before she refreshes the department's Claude membership from its directory.

Claude Enterprise builds this check into SCIM provisioning, the Enterprise plan feature that syncs members and groups from an identity provider (IdP). When an admin resyncs manually or saves a mapping change, the admin console shows a preview before anything applies. It appears automatically in the sync flow and lists how many members the sync will add, remove, or modify, along with how recent the directory data is. Ingrid reviews it before confirming. If it showed sixty removals against her four departures, she would cancel the sync and check the IdP directory and the group mappings before continuing.